**Where do the page URL and page heading go in a Claude API search result?**

A retriever often returns a passage together with its address and its heading. When a Go program forwards that passage to the Claude API as a `search_result` block, both labels go along as plain strings. The address, for instance `"https://docs.example.com/auth"`, answers where the text originated and is assigned to `Source`. The heading, for instance `"Authentication"`, names the text and is assigned to `Title`. Both fields live on the Anthropic Go SDK's `anthropic.SearchResultBlockParam`.

```go
pageURL := "https://docs.example.com/auth"
heading := "Authentication"

result := &anthropic.SearchResultBlockParam{
    Source:    pageURL,
    Title:     heading,
    Content:   []anthropic.TextBlockParam{{Text: "Send the API key in the Authorization header."}},
    Citations: anthropic.CitationsConfigParam{Enabled: anthropic.Bool(true)},
}
```